Dmitri, a QA engineer, likes to write down a baseline before he changes anything. He is about to experiment with an agent that prepares an executive for meetings, and he wants to note exactly which parts are switched on out of the box so his later comparisons mean something.

For the Chief of Staff breakout in Anthropic's agent-sdk-workshop repository, the baseline is the starting config in `config.py`. It enables three tools: `schedule`, `knowledge` and `memory`. It also enables two sub-agents, which are helpers that the main agent can delegate work to: `summarizer` and `writer`. The `verifier` sub-agent is not part of the starting set and has to be added. With that list recorded, Dmitri can add or remove a component in `config.py` and run `./workshop breakout chief-of-staff` again after each change.